The `vault_ids` field attaches vault credentials to a session in Claude Managed Agents (beta). It is an optional array of vault IDs in the CreateSession body, and the credentials it brings cover two things: authentication for MCP servers and environment variables.

```json
{
  "agent": "agent_abc123",
  "environment_id": "env_abc123",
  "vault_ids": ["vlt_abc123"]
}
```

A request without it is still valid, since the required fields of CreateSession are `agent` and `environment_id`.